**Extensions are disabled across our Claude Desktop fleet even though `isDxtEnabled` is in our policy. What happened?**

The DXT key names were replaced. Claude Desktop v1.40609.0 (2026-08-27) deprecated two of them:

- `isDxtEnabled` became `isDesktopExtensionEnabled`.
- `isDxtSignatureRequired` became `isDesktopExtensionSignatureRequired`.

The old names were accepted until October 7, 2026, 12:00 PM Pacific Time. After the cut-off they are unreadable, and the result is restrictive: extensions are disabled, or only signed extensions load, until the name is updated. Rename both keys wherever your managed configuration uses them.